`client.beta.deploymentRuns.list` is the TypeScript SDK method for iterating over deployment runs, the records Claude Managed Agents (beta) writes for each trigger attempt of a deployment. Setting `has_error: true` restricts the results to failed runs.

```typescript
for await (const run of client.beta.deploymentRuns.list({
  deployment_id: deployment.id,
  has_error: true,
})) {
  console.log(run.created_at, run.error?.type, run.error?.message);
}
```

Over raw HTTP, the same query is `GET /v1/deployment_runs?deployment_id=...&has_error=true`, sent with the `managed-agents-2026-04-01` beta header.